**Model IDs in "Using Haiku as a sub-agent"**

`claude-haiku-5-5` and `claude-opus-5-5` are the two model IDs in the Claude Cookbook recipe "Using Haiku as a sub-agent." The first identifies Claude Haiku 5.5, which runs the sub-agents that extract information from earnings PDFs, and the Python code stores it in `MODEL_NAME`. The second identifies Claude Opus 5.5, the orchestrator, and is passed as a literal string when the recipe asks it to write the sub-agent prompt.

```python
MODEL_NAME = "claude-haiku-5-5"

response = client.messages.create(model="claude-opus-5-5", max_tokens=2048, messages=messages)
```